A general counsel at a mid-sized retailer has a backlog of ad copy awaiting review and no engineers to build anything for her. She asks whether people who don't program have made useful tools. Anthropic reported two cases from inside the company, noting that neither team writes code but both are experts in their fields. Its legal team worked with Claude to build a Slack-based legal review tool that automatically draws redlines, or marked-up edits, from the team's own playbook. Anthropic said this brought marketing reviews from three days down to 24 hours, with easy fixes made before a lawyer reviews the draft. Its finance team turned a long business update document for executives into an interactive page, which the whole team now updates together with Claude.